A small agency builds booking agents for two sailing-charter clients, each in its own Claude workspace. After switching to the second client's credentials, the developer found that `ant apply` wouldn't run.

The refusal is deliberate. `ant apply` (CLI 1.30.0 or later) tracks the resources it creates in a lockfile, `claude-lock.json`, which also names one organization and one workspace. Credentials that resolve anywhere else are rejected. Left to itself, the command looks for the lockfile by searching upward from the current directory, which is how it found the first client's file.

The agency should keep one lockfile for each organization or workspace and select the right one explicitly:

```bash
ant apply --lock-file locks/client-b.json .
```

The credentials in use must match the organization and workspace recorded in the selected file.